Claude prompt caching sets a minimum cacheable prompt length for each model, and its lowest tier is 512 tokens. The tier covers Claude Fable 5.2, Fable 5.1 and Fable 5; Claude Mythos 5.2, Mythos 5.1 and Mythos 5; Claude Opus 5.6, Opus 5.5 and Opus 5; Claude Sonnet 5.6 and Sonnet 5.5; and Claude Haiku 5.5. On these models, a shorter prompt is processed without caching. Amazon Bedrock's minimums are covered separately in the Bedrock prompt caching documentation.